The `strict` setting on a Claude API tool definition turns on strict tool use when it is written as `strict: true`. With it enabled, the inputs that Claude sends to the tool follow the tool's schema. Those inputs are the `input` object in a `tool_use` block, and the schema is the tool's `input_schema`. The setting is relevant to invalid tool calls, where an attempted call is faulty in ways such as a missing required parameter.